The bring-up sequence for the containerized NVIDIA OpenShell gateway in Anthropic's openshell-policy quickstart has five commands, run in this order:

```sh
make dev
make ops-image
make pki
make gateway-up
scripts/ops openshell status
```

`make dev` runs on the machine itself. It creates the `.venv` used by `make apply` and the gRPC client, which is shared with the ops container (the container beside the gateway where `scripts/ops` runs commands). The last command should report "Connected" and "Authenticated (mTLS transport)".